**Q: Twinkle Hub's UK data is only Parliament stuff, right?**

No, Parliament accounts for two of the four items. For the United Kingdom, the Twinkle Hub listing in the Claude marketplace names parliamentary bills, members, food hygiene ratings and the national data catalogue.

Bills and members are the parliamentary part. Food hygiene ratings and the national data catalogue are the other two items. The United Kingdom is one of seven jurisdictions whose government and parliamentary open data Twinkle Hub places in a single queryable interface.